Turning H&E slides from the TCGA database into insights that are granular and can be queried is the job of an agent described in Owkin's Claude marketplace listing. That agent is called HistoPLUS. Owkin, which builds AI agents for biology, states in the listing that its connector, the Owkin connector, currently powers this agent.